The "three-state rule" belongs to the privilege-log-review skill in the litigation-legal plugin of Anthropic's claude-for-legal repository. It tells Claude never to decide silently that a subjective threshold isn't met. The skill lists the kinds of uncertain call it has in mind: dominant purpose unclear, litigation contemplation borderline, mixed legal/business content, and ambiguous third-party presence. On any such call, Claude is to keep the privilege designation on and add a ⚠️ flag for the attorney.